**Three things to create, one guided flow**

A solo developer behind a wine-pairing app has heard that letting her EKS pod reach the Claude API without a static key involves three separate Anthropic resources. She isn't sure which comes first or where each one is made.

The feature is Workload Identity Federation (WIF), and the Claude Console handles the order for her:

1. Go to the Workload identity page, `platform.claude.com/keys/workload-identity`.
2. Click **Connect workload**.
3. Select the **AWS** tile.

The wizard then registers the federation issuer (the cluster's OIDC issuer, which signs pod tokens), creates the Anthropic service account, and creates the federation rule that maps matching tokens to that account.

If she later prefers automation, the Admin API is the other route. The issuer and rule take the same values either way, so what she enters in the wizard carries over.